**Q: I thought restoring to a checkpoint in Claude Code would clear out the files Claude made afterwards. They're still in my project, and there's a message about keeping them. Did I do something wrong?**

That's what Claude Code does when a restore fails. The message `Kept N files created since then, because a restore failed` tells you that the `N` files Claude created after the checkpoint (the earlier point you chose to go back to) were left in place.

What happens to them is your decision. If you don't want the files Claude created after the checkpoint, delete them yourself. If they are useful, leave them where they are.